During testing of a book club app, Omar sees a member added twice to the attendee list after her phone briefly lost signal. Another member sat waiting to be admitted while the app showed nothing useful.

The event and state handling check in the Meeting SDK Android runbook, from the partner-built Zoom plugin for Claude, covers both cases with three instructions. Correlate meeting or session state changes with participant identity and role. Handle reconnect and waiting-room transitions explicitly. Keep callback, promise and event handlers idempotent, meaning that running one twice has the same effect as running it once, in order to avoid duplicate actions.

Omar would make his attendee handler safe to run again for the same person, tie each state change to who the participant is and what role they hold, and write explicit handling for reconnecting and the waiting room.